The system prompt, the tools and the earlier messages are three parts of a Claude Messages API conversation where edits carry a risk. Changing any of them can invalidate thinking blocks that come later in the conversation. A thinking block holds a signature, which is an encrypted copy of Claude's full reasoning that Claude can pick up in a later turn. Not every edit causes the problem, and the rules for preserved thinking set out which changes are safe.